**Q: I wrote out a list of field names by hand, copied from one of the generated types in the Anthropic SDK for Python. Does that need any special test?**

Yes, it needs a tripwire test, which compares a hand-written list with the generated type it was derived from and fails when the spec changes one without the other. The SDK's CLAUDE.md guide requires one for anything hand-listed from generated code. It names three cases:

- the fields an accumulator folds
- the union members a tuple tracks
- the literals a map covers

The guide gives the risk plainly: without a tripwire, a new field or variant is dropped silently.